A language model calling a tool over the Model Context Protocol (MCP) can fix a rejected argument and complete its task unaided when the validation message lands in its context window. Getting it there means reporting the failure as a Tool Execution Error, in the tool result, rather than as a Protocol Error at the JSON-RPC level. This reclassification is what SEP-1303 put forward; the proposal dates from 2025-08-05, has Final status, and does not reflect later protocol changes.